Several integrations running under the same parent organization draw on the same request allowance. If they send 450 requests to `/v1/compliance/*` endpoints in a minute, 150 remain for that minute out of 600. A standalone Claude Console organization, which has no parent, gets the 600 per minute for itself. Calls to remote session endpoints must also fit a second request budget, whereas calls to local session endpoints face no limit beyond this one, the Compliance API's shared rate limit.